**Analytics & Search Console Skills: an overview**

Analytics & Search Console Skills is a plugin from Automations.app, listed in the Claude plugin marketplace. Its listing describes 20 practical skills for working with two Google products: Google Analytics 4, usually shortened to GA4, and Google Search Console. Two of the kinds of work that the listing names are setup and reporting.

*Setup.* Six items fall under setup in the plugin's description:

1. Tracking
2. GTM (Google Tag Manager)
3. Consent
4. Key events
5. Sitemaps
6. Indexing

A user who needs to put tracking in place, handle consent or deal with a site's sitemaps and indexing is asking for work that the plugin says it covers.

*Reporting.* The plugin also helps build four kinds of output, according to Automations.app's listing:

1. Custom reports
2. Explorations
3. Dashboards
4. Ecommerce funnels

The figure of 20 is the total number of skills in the plugin, across both GA4 and Search Console. Setting up the six items above and building the four outputs above are both among the jobs those skills are described as doing, so a single plugin from Automations.app addresses the configuration of measurement as well as the reports, dashboards and funnels.